Lumin's plugin for Claude includes three template tools among those on its Claude marketplace listing:

- `lumin_get_templates`
- `lumin_get_template_details`
- `lumin_generate_document_from_template`

A fourth tool, `lumin_send_signature_request_from_template`, also works with templates: it sends a signature request from one. With Lumin connected, Claude can generate documents from the user's Lumin templates as part of handling contracts and e-signatures in a chat.